A marketing lead at an outdoor-gear retailer handles everything from traffic reports to checkout funnels and wants one add-on for Claude that covers the whole spread of her web analytics work. In the Claude marketplace, the plugin Google Analytics Skills – Automations.app fits that description. Automations.app made it, and it bundles 12 skills for GA4, short for Google Analytics 4.

Those 12 skills cover eight areas: traffic and attribution, key events, funnels, ecommerce, tagging audits, report QA, the Data API and BigQuery reconciliation. Her funnel questions, her ecommerce reviews and her checks on finished reports all fall within that list. To get the plugin, she opens its marketplace page and uses the "Add to Claude" link, which opens in a new tab.